**A saved speed setting does nothing on Google Cloud**

Fatima, a platform administrator at an insurer, wanted every developer's Claude Code to answer quickly by default. She added `"fastMode": true` to the managed settings, then to a project's settings, and nothing changed. Her company uses Claude through Google Cloud.

That key controls fast mode, which makes supported models up to 2.5x faster at a higher cost per token. On both Google Cloud's Agent Platform and Claude Models on Google Cloud (Anthropic managed), Claude Code ignores `"fastMode": true` when it is saved in user, project, local, or managed settings.

Two methods work on these providers. Developers run `/fast` in each interactive session. For non-interactive runs, they pass a supported model and `--settings`, as in this example with Fable 5.2, which both providers support:

```bash
claude -p "Summarize this project" --model claude-fable-5-2 --settings '{"fastMode": true}'
```